**Q: I've been building agents in Microsoft Copilot Studio for a while. Which Anthropic models were added there in September 2025, and what were they pitched for?**

Two were added. On September 24, 2025, Claude Sonnet 4 and Claude Opus 4.1 became available as model options in Microsoft Copilot Studio, the tool for creating and customizing enterprise-grade agents. Anthropic's announcement said the launch let users build, orchestrate and manage agents powered by Anthropic models, and it named three uses: deep reasoning, workflow automation and flexible agentic tasks. Trying Claude in Copilot Studio required opting in through Microsoft's Frontier Program.